**New here. My eval gives the model a contract PDF to read before the question. Do I put the file in the first transcript turn so it shows up in the hillclimb report?**

Input artifacts belong on the test case itself. In hillclimb's `state.json` (schema v2), an `Example` has an optional `attachments` array for them, and the transcript view in `report.html` renders those items above the first user turn. Each entry is an `Attachment` shaped `{ kind?, ref, alt? }`: `ref` points to the artifact and is the only required key, while `kind` and `alt` can be left out.

```json
{
  "id": "contract-3",
  "prompt": "When does this agreement renew?",
  "attachments": [
    { "kind": "pdf", "ref": "inputs/contract-3.pdf", "alt": "Service agreement" }
  ],
  "results": {}
}
```